"People fill their carts and then vanish," a ceramicist tells her studio mate. Her Big Cartel shop gets plenty of mugs added to carts, but few of those carts turn into paid orders, and she cannot tell what puts buyers off.

One skill in the BigCartel Sales & CRO Skills - Automations.app plugin, listed in the Claude marketplace, targets this stage. It is called `audit-big-cartel-cart-and-checkout`, and it diagnoses cart or checkout drop-off, the loss of shoppers between adding an item and paying. The skill draws on two inputs. The first is public storefront signals. The second is merchant-supplied funnel data, so the ceramicist has to provide her own figures on how shoppers move through the steps. Its stated aim is to reduce surprises of three kinds: shipping, variant and payment.